**Prompt Evaluation with Claude: Goals and Datasets**

A custom prompt evaluation workflow is a repeatable way to find out how well a prompt for Claude performs. It begins with two pieces of work. The developer first writes an initial prompt and then generates test data that shows how that prompt holds up.

The test data is called an evaluation dataset. It holds the inputs that are fed into the prompt under test, so that the prompt's performance can be checked against them.

The Claude Academy course "Claude with Google Cloud's Vertex AI" illustrates the idea with a prompt that helps users write AWS-specific code. The prompt has to support three kinds of output:

- Python code
- JSON configuration files
- Regular expressions

One requirement applies to all three. When a user asks for help with a task, the answer must come back clean, in one of these formats, with no extra explanations, headers or footers.

The dataset for this prompt has a simple shape. It is a JSON array of objects, and every object has a `"task"` property that describes what Claude should accomplish:

```json
[
    {
        "task": "Create a Python function to extract the AWS account ID from an ARN"
    }
]
```

A full dataset continues with more objects of the same form. Each `"task"` value is one input to the prompt, and the response that Claude gives to it can be judged against the goal of clean Python, JSON or regex output.